**Q: I'm fairly new to this and cleaning up after our Claude Code self-hosted Agent Proxy machine was exposed. The old proxy is shut down. Which passwords and tokens do I actually have to change?**

Rotate every credential that the old proxy could read. When the proxy's machine is exposed, anything the proxy had or saw counts as exposed, so the list includes:

* Bundle credentials, meaning those saved in a Claude Tag bundle.
* The credentials of each connector that was added without a bundle.
* Sign-ins that sessions sent through the proxy.

Rotation is the second stage of the response. It comes after you cut off the old proxy and before you set up its replacement with a new Agent Proxy key and new certificate authorities (CAs).